The printify-listing skill, included in the Claude marketplace plugin Create Listing for Etsy, writes an Etsy title, 13 tags and a description for a Printify product. It then puts them back on the product in Printify. The skill is used when a seller works with Printify or print on demand and wants better listing text.